**File tour: the three modules of a Claude support chatbot test app**

How well a support prompt performs is difficult to tell until it is deployed in a test production setting and put through evaluations. Anthropic's customer support agent guide therefore builds a small application from the prompt, the Anthropic Python SDK and a Streamlit user interface. It needs Python 3.10 or later and an API key in the `ANTHROPIC_API_KEY` environment variable.

```bash
pip install anthropic streamlit python-dotenv
```

**`config.py` holds the settings.** `MODEL = "claude-opus-5-6"` sits beside `TOOLS`, a Python list whose one dictionary defines the `get_quote` tool through `name`, `description` and `input_schema` keys. The module also supplies `IDENTITY`, used as the system prompt, and the `get_quote` function.

**`chatbot.py` wraps the SDK.** It opens with its imports and the start of the class:

```python
from config import IDENTITY, TOOLS, MODEL, get_quote
from anthropic import Anthropic
from dotenv import load_dotenv

load_dotenv()


class ChatBot:
    def __init__(self, session_state):
        self.anthropic = Anthropic()
        self.session_state = session_state
```

`Anthropic()` receives no arguments, and `session_state` is where the conversation's messages live. Only one method, `generate_message(messages, max_tokens)`, contacts the API, and the tool list from `config.py` is sent there:

```python
response = self.anthropic.messages.create(
    model=MODEL,
    system=IDENTITY,
    max_tokens=max_tokens,
    messages=messages,
    tools=TOOLS,
)
```

That call is wrapped in `try`/`except Exception as e`, so a failed request comes back as the dictionary `{"error": str(e)}` instead of propagating.

**`app.py` draws the chat window.** It creates `ChatBot(st.session_state)`, passes each typed message to the bot and displays the reply. The command `streamlit run app.py` starts it.